**How should I render a cited Claude answer as one paragraph with footnote marks? The response came back in little pieces.**

Those pieces are normal. With citations enabled, the Claude API spreads the answer over several `text` blocks in `content`. A block that states a supported claim has a `citations` array, while linking text such as " and " has no `citations` field at all. Walk the blocks in order, join their text, and add marks only where citations exist. Here `body` is the response JSON parsed into a Python dict:

```python
out, notes = "", []
for block in body["content"]:
    out += block["text"]
    for c in block.get("citations", []):
        notes.append(c["cited_text"])
        out += f"[{len(notes)}]"
```

Using `.get` keeps the loop from failing on the uncited blocks.